# SDK spans show prompts but destination spans don't

An organization sets both its Anthropic SDK client and its Claude API OpenTelemetry destination to Full content, the mode that includes prompts and responses. The SDK's spans behave as configured. The destination's spans arrive with metadata alone, and they also lack refusal categories, `user.id`, and batch requests' `custom_id`. This split is expected when destinations are held to metadata regardless of mode while SDK spans are untouched, which is what happens for an organization that has a HIPAA or FERPA data-handling restriction with Anthropic.